The dropdown for choosing a project owner in a ticketing company's PHP admin panel stops after ten people. It is filled from the company's Anthropic organization, and newer colleagues complain that they cannot be picked.

The panel calls Claude Platform's Admin API, which manages the organization's members, workspaces and keys, and it reads the result with the single-page method. In the PHP SDK, `->getItems()` returns one page only. `->pagingEachItem()` is the method that auto-pages, and it requires version 0.55.0 or later.

```php
// one page
$client->beta->organization->users->list(limit: 10)->getItems();

// auto-pages (0.55.0+)
$client->beta->organization->users->list(limit: 10)->pagingEachItem();
```

The fix has two steps. The developer confirms that the installed PHP SDK is at least 0.55.0, upgrading if it is older, and then builds the dropdown from `pagingEachItem()` so that every member is offered.